**Can we just launch our retail AI pilot and work out how to measure it later? What would we even measure?**

Anthropic's Enterprise AI Transformation Guide for Retail advises the opposite order: set concrete success metrics that stakeholders understand and accept before launching any pilot. It says these typically span six dimensions:

- Adoption: daily active users, feature utilization rates, session frequency across departments
- Efficiency: time savings, inquiries handled per hour
- Quality: for example, brand voice consistency ratings
- Customer impact: conversion improvements, reduced cart abandonment, more repeat purchases
- Revenue and margin impact: sales lift, reduced markdowns, average order value, customer lifetime value
- Satisfaction: Net Promoter Scores (NPS), task difficulty ratings, willingness to recommend tools to colleagues